**Q: Experienced with long-running agents, new to Claude's computer use tool. Is testing right after each change enough when work continues over several sessions?**

Not on its own. An agent that spans multiple sessions should also run end-to-end verification when each session begins, in addition to checking after implementation. The reason is regressions left behind by prior sessions: browser-based checks catch ones that code-level review alone misses. Make the verification pass the first step of every session. Anthropic's engineering article "Effective harnesses for long-running agents" (https://www.anthropic.com/engineering/effective-harnesses-for-long-running-agents) covers the details.